Git and gh commands are taken out of a shell line before Claude Code's privacy mod searches it for scripts that hold the user's email address and an identity-declaring word. A git command runs from a first word `git`, after any `VAR=value` assignments, to the next `&`, `|`, `;` or newline, with whole quotes and a heredoc to its closing word. So `git add fetch.py`, a multi-line commit message or a pull request body may name a script. A heredoc that isn't git's, such as `bash <<EOF`, stays searched, and `"git"`, `(git`, `env X=1 git` and `git.exe` are read like any other line.